Hannah manages a core facility and is reading a benchmark report from a staff analyst. It lists half a dozen abbreviated scores, and she wants to know which ones say the technologies blended and which say the biology survived. The sysVI reference of the scvi-tools skill, shipped in the bio-research plugin of anthropics/knowledge-work-plugins, sorts the key integration metrics into two categories.

Batch mixing is measured by ASW_batch and graph connectivity. Biological conservation is measured by NMI, ARI and ASW_label.

The split mirrors how sysVI (System Variational Inference) divides variation: system variation covers technology, study and lab effects, while biological variation covers cell type, state and trajectory. Hannah can read ASW_batch and graph connectivity for the mixing question, then NMI, ARI and ASW_label for the conservation question. In the reference, these metrics are listed alongside the scib-metrics `Benchmarker` run.